**Why the request produced only a chat reply**

A finance analyst types "Summarize our Q3 results" into Claude and receives a few paragraphs in the chat, not the shareable page he had pictured.

To get an artifact, an output that opens beside the conversation and can be edited and shared, he should ask for the deliverable: "turn our Q3 results into a one-page doc for the leadership team." Docs require a paid plan with that experience turned on.

Three more habits improve results. He can be specific about features: a budget tracker with expenses by category, a pie chart and an over-budget warning beats "Build a budget tracker." He can describe the end user, since a flowchart for new employees differs from one for engineers. He can also ask at the end of a conversation, when Claude already understands the problem.